**Architecture decision record: Rust SDK and Terraform for a Claude integration**

**Status:** accepted.

**Context.** We are building a Rust service that calls Claude. The hosting platform is undecided, and we manage Anthropic resources with the Anthropic Terraform provider.

**Decision 1: use Anthropic's Rust SDK.** We add the `anthropic` crate from crates.io with `cargo add anthropic`.

- It keeps the platform choice open. When it launched on December 16, 2026, it worked with the Claude API, Amazon Bedrock, Claude Platform on AWS, Claude Models on Google Cloud in both the Anthropic managed and Google managed versions, and Microsoft Foundry.
- It covers what we would otherwise write ourselves. The launch version had typed requests and responses, streaming, structured outputs, retries, pagination, and OpenTelemetry tracing.
- It offers a choice of credentials: an API key, Workload Identity Federation, or an `ant` CLI profile.

**Decision 2: a person approves every upgrade of either dependency.**

- The Rust SDK launched as a public beta, and its minor releases can include breaking changes until version 1.0.
- The Terraform provider release announced on December 15, 2026 changed some arguments and attributes into objects. Setting one as a string stops `terraform plan`, which our pipeline would catch. Comparing one with a string produces no error, which our pipeline would miss, and Terraform can then change, destroy, or create resources.

**Consequences.** Upgrades take longer. For the provider, the approver works from its changelog, which has the full list of changes and the steps, and reads the plan before anything is applied. For the SDK, we revisit the rule at version 1.0.